**How does the Claude PHP SDK work out which fields and types my JSON reply should have? I'd like to extract order details.**

It reads your class's PHP 8 property types. For structured outputs, the SDK derives a JSON schema from those types and transforms it. The class must implement `StructuredOutputModel` and use `StructuredOutputModelTrait`:

```php
use Anthropic\Lib\Concerns\StructuredOutputModelTrait;
use Anthropic\Lib\Contracts\StructuredOutputModel;

$client = new Client();

class OrderInfo implements StructuredOutputModel
{
    use StructuredOutputModelTrait;

    public string $customer;
    public bool $gift_wrap;
}

$message = $client->messages->create(
    maxTokens: 1024,
    messages: [['role' => 'user', 'content' => 'Extract: Lee Park wants the order gift wrapped.']],
    model: 'claude-opus-5-6',
    outputConfig: ['format' => OrderInfo::class],
);
```

The class name goes in `outputConfig` under the `format` key. Note the two namespaces: the interface lives in `Contracts` and the trait in `Concerns`. A successful parse makes an `OrderInfo` instance available from `$message->parsedOutput()`; a failed one returns `null` or an error array.